The company-wide total from an e-signature vendor's reporting job looks too small, and several workspaces never appear in it. The vendor uses Claude Platform on AWS across more than one region, and the job calls a single regional endpoint.

There, a request to the Usage and Cost Analytics API (beta) covers only the workspaces in the AWS region of the endpoint it reaches. An organization-wide figure takes one call per region, with the job adding the results together.

The vendor should also drop some planned breakdowns. On Claude Platform on AWS, these dimensions are `null` on every row:

- `user_profile_id`, `claude_tag_category` and `claude_tag_user_id`
- the Claude Managed Agents dimensions `agent_id`, `environment_id`, `deployment_id` and `session_id`

Grouping by any of them on this platform separates nothing, because every row holds the same `null`.